Someone who wants to install a mod another person wrote for Claude Code, or move to a newer release of it, uses the `/plugin` commands. The author, for their part, records the mod's version in the manifest. Both steps work this way for one reason: every mod is a Claude Code plugin, one that carries a hooks module as its entry file.